**One organization's sessions all have `"tags": {}` — our encryption setup?**

*That org uses a customer-managed encryption key. Related, or coincidence?*

Related. The Claude Compliance API returns `tags` (user-set labels such as a cost code) as `{}` for a local session whose organization uses a customer-managed encryption key. Local sessions are those that run on users' machines.

An empty object has other causes too. The session's organization may not be eligible for tags, which are limited to eligible Claude Enterprise organizations. Or the session's latest Claude API call had no tags, or was made in a claude.ai project. These cases are examples rather than an exhaustive list, so `{}` can arise in other situations.